The design lead at a travel agency opens one of her projects on December 2, 2026, looking for the transfer option that a friend at another company already has. She can't find it. She also wonders how long the design system her team already brought over will stay editable on the old site.

The option is Move to Claude, which brings a project from the standalone Claude Design site at claude.ai/design into Claude. As of Anthropic's December 1, 2026 changelog entry, it was rolling out to paid plans in stages, so it may not have reached her organization yet. Its arrival also answers her second question. Design systems that have already moved become read-only on the standalone site once Move to Claude reaches the organization. The site itself closes on December 14, 2026.